`bootstrap_url`, the address of the Claude Office add-in's bootstrap endpoint, has a recommended CORS preflight response:

```
Access-Control-Allow-Origin:  https://pivot.claude.ai
Access-Control-Allow-Methods: GET
Access-Control-Allow-Headers: Authorization, X-Claude-User-Agent, *
```

Behind API Gateway or Cloud Functions, the `OPTIONS` preflight must be configured as well as the handler's response headers. The claude-for-msft-365-install bootstrap guide describes `*` for request headers as safe here, since security comes from the Entra token and not from header filtering. It says to keep `Allow-Origin` pinned to `https://pivot.claude.ai`.